**Are Haiku models left out of web search? I thought it was for the big models only.**

Haiku is included. The Claude API's web search tool supports these models, by family:

* Fable: Claude Fable 5.2, 5.1 and 5
* Mythos: Claude Mythos 5.2, 5.1, 5 and Mythos Preview
* Opus: Claude Opus 5.6, 5.5, 5, 4.8, 4.7, 4.6 and `claude-opus-4-5-20251101`
* Sonnet: Claude Sonnet 5.6, 5.5, 5 and 4.6
* Haiku: Claude Haiku 5.5 and `claude-haiku-4-5-20251001`

Support for the tool is separate from support for dynamic filtering, where Claude filters search results with code. That feature is available with Claude 4.6 and later models and Claude Mythos Preview.